**Can I rename the environment variable on an existing vault credential with a simple in-place update?**

No. In the Anthropic Terraform provider, the `anthropic_beta_vault_credential` resource takes the variable's name in `secret_name`, inside the `auth.environment_variable` configuration, and that name is immutable once the credential has been created. Editing it makes Terraform replace the resource: the existing credential is destroyed and a new one is created. The secret's value behaves differently, since a new `secret_value_wo` is sent in place when you also change `secret_value_wo_version`.